**`requestedSchema` with several fields in MCP form mode**

`requestedSchema` defines the data that a form mode elicitation collects in the Model Context Protocol (MCP), specification 2026-07-28, and it can hold several properties. Here `name` and `email` are required strings, `email` has the `email` format, and `age` is an optional number with a minimum of 18:

```json
{
  "method": "elicitation/create",
  "params": {
    "mode": "form",
    "message": "Please provide your contact information",
    "requestedSchema": {
      "type": "object",
      "properties": {
        "name": {
          "type": "string",
          "description": "Your full name"
        },
        "email": {
          "type": "string",
          "format": "email",
          "description": "Your email address"
        },
        "age": {
          "type": "number",
          "minimum": 18,
          "description": "Your age"
        }
      },
      "required": ["name", "email"]
    }
  }
}
```

An accepted result puts the values in `content`:

```json
{
  "action": "accept",
  "content": {
    "name": "Monalisa Octocat",
    "email": "octocat@github.com",
    "age": 30
  }
}
```